**A platform pulled our content after someone filed a DMCA notice, and I've never dealt with one. What does the ip-legal plugin do for the receiving side?**

Use respond mode of the takedown skill in Anthropic's claude-for-legal ip-legal plugin:

```
/ip-legal:takedown --respond
```

It triages a §512(c)(3) takedown notice that a service provider has told you about, and it works in four steps. First, Claude reads the notice and extracts its key details. Second, it assesses your position. Third, it lays out four options with their tradeoffs (comply, send a counter-notice, engage the sender, or ignore) and recommends one with two sentences of rationale. Fourth, it writes a triage memo. The result is a first read for an attorney to evaluate, not legal advice.